**Design note: records for Cowork and Claude Code under Claude Enterprise**

*Purpose.* This note describes what gets recorded when members of a Claude Enterprise organization use Cowork and Claude Code, and where the two products differ.

*Content record.* Both products fall under the Compliance API, the record to rely on for conversation content, and that coverage is generally available for Enterprise customers. Claude Code sessions are covered through the CLI and Claude Desktop, while Cowork sessions are covered through Claude, Claude Desktop, and Claude Mobile. No additional integration belongs in the design, because both use the Compliance Access Key and settings the organization already has.

*Telemetry.* OpenTelemetry export, which optionally sends operational data to an observability stack, has opposite defaults on the two products:

- Claude Code exports operational data by default. Logging prompts is a documented opt-in that the engineering team would have to turn on.
- Cowork includes prompt content in its export by default. Where policy requires that content to be removed, the filtering is done in the organization's collector.

*How long transcripts last.* Data reached through the Compliance API follows its own retention model, which depends on where a session ran. A remote session runs on Anthropic's servers rather than on a member's machine, and its transcript is kept six years regardless of the organization's custom retention window. The activity feed is also kept six years. Local session transcripts from Cowork and Claude Code use the custom window if a finite one is set, and six years if none is.